**Cache breakpoint placement in Claude API prompt caching**

A cache breakpoint marks the end of the static prefix meant for reuse across requests. Anything dynamic that sits above it is a pitfall, and such content belongs in the user turn instead. Two findings call for no repair. A cache that already reads well needs no change, and misses produced by concurrent batch requests are not cache breakers.